Where do the passwords go? A developer setting up a local server for a camping-gear rental agent has extracted the release and is staring at `docker-compose.yml`.

For self-hosted Claude Managed Agents, Docker Compose reads the stack's secrets from a `.env` file beside `docker-compose.yml`. One Bash heredoc writes its five variables:

```bash
(umask 077; set -C; cat > .env) <<EOF
CMA_PG_USER=cma_server
CMA_PG_PASSWORD=$(openssl rand -hex 32)
ANTHROPIC_API_KEY=sk-ant-...
CMA_SERVER__API_KEY=$(openssl rand -hex 32)
CMA_STORE__CREDENTIALS_ENCRYPTION_KEY=$(openssl rand -base64 32)
EOF
```

In order, they are the database role, the database password, the Claude API key for model calls, the server API key that applications send, and the key that encrypts the server's stored secrets. Three values are generated by `openssl`. She opens the file in an editor and replaces `sk-ant-...` with her own key.

If a `.env` from an earlier run is already there, she keeps it and skips this command.